Coinversa Pulse, the Claude marketplace plugin that provides live Hyperliquid trading data, requires a Coinversa account. The account is free, and the user signs in to it at the moment of connecting the plugin. According to the listing, new accounts get a 14-day Pro trial; the offer is stated for new accounts specifically.